A subtitle-editing tool estimates each request's cost by counting everything in the history. The estimate matches when a session moves from Claude Opus 5 to Claude Fable 5.1, but runs high when it moves the other way.

Billing follows whether the thinking blocks (reasoning replayed from earlier turns) are used. On an upgrade to Claude Fable 5.1 from Claude Opus 5 or Claude Fable 5, the older blocks are kept, fed to the model and counted in input tokens. On a downgrade from Claude Fable 5.1 to Claude Opus 5 or Claude Fable 5, the older model cannot read the Claude Fable 5.1 blocks, so the API leaves them out of that call and does not bill their tokens.

Have the estimator skip unreadable blocks. Stripping them from the history before a downgrade saves nothing.